`"\n".join(unsafe_categories)` produces the category text in `batch_moderate_messages`, Anthropic's Python example of batch content moderation with the Claude API. The result is a plain list of category names, one on each line, with no definitions attached.

```python
unsafe_category_str = "\n".join(unsafe_categories)
```

Another example function, `moderate_message_with_definitions`, handles categories differently. It receives `unsafe_category_definitions`, a mapping that pairs each category with its definition, and includes both the names and the definitions in the prompt sent to Claude.